# Questions and answers before taking Claude Code in Action

**What is Claude Code in Action?**
It is a course on Claude Academy, at academy.claude.com/courses/claude-code-in-action. It teaches developers to run long, hands-off Claude Code sessions whose results they can trust, under four themes: steer, configure, automate and verify.

**How much time does it take?**
About 1 hour. There are 9 lessons and 1 quiz.

**Is there any recognition for finishing?**
Yes, the course awards a completion badge.

**I have never used Claude Code. Should I start here?**
The course assumes you already use Claude Code for single prompts. It also expects basic familiarity with Git and the command line.

**Who gets the most from it?**
Developers who are past the single-prompt stage and want to move to workflows that are longer, less supervised and shared across a team.

**Does it deal with pull requests?**
It does. The part on automating repeat work shows how to wire Claude into pull requests, using managed code review and the GitHub action.

**Can my teammates use the setup I build?**
Yes. A Claude Code setup that you trust can be packaged as a plugin, which your whole team can install. The course places this under verifying and sharing, alongside the techniques for checking unsupervised runs.